**A hook between Claude's `navigate` call and your driver**

When Claude asks to open a URL, there is a moment before your driver (the code operating the browser) acts. Anthropic's Python and TypeScript SDKs fill it by calling a function of yours, handing over a `BetaURLContext` and the unmodified URL string.

```typescript
import { type BetaURLContext } from "@anthropic-ai/sdk/helpers/beta/toolsets";

function urlPolicy(ctx: BetaURLContext, url: string): void {
  // your rules
}
```

This is the beta browser toolset's URL policy: `urlPolicy` in TypeScript, `url_policy` in Python. Don't treat it as network-level protection, since its view ends at the `navigate` URL. You author it and you own its production readiness.